**`StdioServerTransport` in the MCP Kotlin SDK**

`StdioServerTransport` is the Model Context Protocol (MCP) Kotlin SDK class that gives a server its STDIO transport, built on standard input and standard output. The first argument wraps the input stream, and the second is a buffered sink over the output stream:

```kotlin
val transport = StdioServerTransport(
    System.`in`.asInput(),
    System.out.asSink().buffered(),
)
```

A server using this transport must never call `println()`, because writing to stdout corrupts the JSON-RPC messages and breaks the server.